**Q: A Claude Code mod I configured won't load and complains that options don't fit `userConfig`. Where do I change that?**

The line starts with the mod's name, continues with the text below, and then gives a reason:

```
hooks module did not load: options do not fit plugin.json userConfig:
```

It means one of the mod's options fails validation against its `userConfig` field. You might have entered a number above the field's `max`, for example, or a required field might have no value.

Read to the end of the line, which names the `pluginConfigs` entry in `settings.json` that applies. Open that entry and set the missing value, or change the one that fails validation.